**Four mistaken beliefs about MCP tunnels on Claude Platform**

An MCP tunnel makes MCP servers in your own environment, called upstream servers, usable from Claude Platform. On Kubernetes, Anthropic's Helm chart installs the tunnel stack. Each belief below is followed by a correction.

**"Anyone can start using tunnels today."** MCP tunnels on Claude Platform are in research preview. Request access first.

**"Once Helm reports success, the work is done."** The chart installs the stack and attaches it to a tunnel. Putting a server to use comes afterwards, when you attach that upstream server to a Managed Agent or to the Messages API, using a URL of the form `https://<route>.<your-tunnel-domain>/<path>`.

**"Tunneled servers are only for Managed Agents."** A Messages API request can use a tunneled upstream server too. A developer who calls the Messages API directly does not have to build a Managed Agent to reach one, and a Managed Agent session is equally valid.

**"Security ends with the initial credentials."** Anthropic's security guidance for MCP tunnels deals with what to do after a breach, how to rotate credentials and how to harden the setup. Rotation carries a real hazard when the tunnel was provisioned manually, without programmatic access. Clicking **Rotate token** in the Claude Console invalidates the current token at once, and a pod that restarts with the old token cannot reconnect until the Secret is updated and the rollout completes. Apply the new token promptly:

```bash
kubectl -n mcp-tunnel create secret generic mcp-tunnel-token \
  --from-literal=tunnel-token='eyJ...' --dry-run=client -o yaml | kubectl apply -f -
kubectl -n mcp-tunnel rollout restart deploy/mcp-tunnel
```

With programmatic access, where the chart authenticates through Workload Identity Federation, the chart handles the rotation atomically, which suits stricter availability requirements.